**Claude artifacts are private by default**

A Claude artifact starts out private to the person who created it. Nothing about it is shared until that person chooses to share it. The rule is the same on the Free, Pro, Max, Ultra, Team and Enterprise plans, and it doesn't depend on where the artifact was made: in a chat, from a template, or in Claude Code. Home screen widgets, which are in beta, can't be shared at all.